`chmod 644 data/tls.key` loosens the mode of the TLS key file so that the proxy of an MCP tunnel on Claude Platform (research preview) can open it. The proxy container runs as a non-root user, and a key left at mode `0600` makes it exit with `open /data/tls.key: permission denied`.

```bash
chmod 644 data/tls.key
```